An agent built on a Claude 4-generation model can still be given packaged workflows, context, and best practices if its model ID is one of six. Two of those IDs end in a date: `claude-haiku-4-5-20251001` and `claude-opus-4-5-20251101`. The other four have no date suffix: `claude-sonnet-4-6`, `claude-opus-4-6`, `claude-opus-4-7`, and `claude-opus-4-8`. Each is a supported model for skills in Claude Managed Agents, a beta feature.